**Q: I heard uploading files beats pasting them into the prompt. Should every attachment in our Claude app go through the sandbox?**

Only the ones with something to extract or compute. For large tables and artifacts, the Claude API pattern is the Files API plus code execution: you mount the file, the model computes in the sandbox, and only the answer enters context. Finding the ten slowest rows in a large latency export is a good fit, since the rows stay out of the prompt.

When there is nothing to extract or compute, skip the pattern, because the sandbox round-trip only adds tokens. The sandbox also has its own cost: container time bills hourly beyond a free allowance.